**Q: Our MCP Sampling requests set `includeContext: "allServers"`. I assumed switching to `"thisServer"` was the safe fix. Is it?**

No, both values are Deprecated. In the Model Context Protocol (MCP) specification, the Sampling values `includeContext: "thisServer"` and `includeContext: "allServers"` were deprecated together in revision `2025-11-25`. The migration path is to omit the `includeContext` field entirely or to use `"none"`:

```
includeContext: "none"
```

These values have no removal date of their own. Their earliest removal follows that of Sampling (SEP-2577), which is the first revision released on or after 2027-07-28. Sampling as a whole was deprecated in `2026-07-28`, with direct integration with LLM provider APIs as its migration path, so fixing the field value addresses only the narrower deprecation.